**Q: I set the Claude apps gateway's drain window and the Kubernetes grace period to the same number. We also have a `preStop` hook, but I assume that runs before the clock starts. Is this fine?**

Both parts need fixing. The grace period, `terminationGracePeriodSeconds` on Kubernetes or `stopTimeout` on Amazon ECS, defaults to 30 seconds on both platforms. It must be at least 5 seconds longer than the drain window, the time that the Claude apps gateway (v2.1.274 or later) gives open requests after `SIGTERM`. Otherwise the orchestrator kills the gateway before the drain finishes.

On Kubernetes, the grace period starts counting before the `preStop` hook runs, so add the hook's duration too. With `CLAUDE_GATEWAY_DRAIN_TIMEOUT_MS` at `110000` and a 10-second hook, you need at least 110 + 5 + 10 = 125 seconds.